Giving a workload organization-admin access on Claude Platform is treated as a deliberate human action. For each organization, someone opens the Claude Console one time and creates a Workload Identity Federation rule for a trusted workload. From that point the workload can handle federation issuers and all workspace-scoped rules through the Admin API, which brings the remaining configuration under infrastructure as code. The rule needs `oauth_scope: org:admin`, and its target service account needs `organization_role` set to `admin`.